**Using `stop_reason.event_ids` without answering twice**

`stop_reason.event_ids` on the newest `session.status_idle` event shows which calls to answer when you reconnect to a paused Claude Managed Agents (beta) session. With async tools the list can be incomplete. Three checks apply to each entry:

1. A call you approved earlier still shows `ask`, so look through the session's events for your `user.tool_confirmation` before sending another.
2. Skip the call if its session thread has terminated.
3. Skip it if the thread already shows an `agent.tool_result` or `user.custom_tool_result` for it that you didn't send.